Tomasz, a hobbyist building a Kotlin tool server for Claude for Desktop, wanted to see when his code ran. He added a line that printed "Processing request" inside a handler. After that, his server stopped working, even though the tool logic had not changed.

His server is a STDIO-based Model Context Protocol (MCP) server, one that communicates over standard input and standard output. In Kotlin, `println()` writes to standard output (stdout) by default. Anything written to stdout corrupts the JSON-RPC messages, the protocol messages the server exchanges with its client, and breaks the server.

A STDIO-based MCP server written in Kotlin must therefore never use `println()`. Tomasz removes the call and sends his diagnostics through a logging library that writes to stderr or to files. The ban is specific to STDIO servers; for an HTTP-based MCP server, standard output logging is fine.